**`get_prompt` supplies the messages, `mcp_message` reshapes them**

`get_prompt` is the method of a Python Model Context Protocol (MCP) client session that retrieves a prompt by name. The returned object has a `messages` list in MCP format, and the Anthropic SDK helper `mcp_message` converts each entry to Claude API message format. Here `mcp_client` is an initialized `ClientSession` and `client` is `AsyncAnthropic()`:

```python
from anthropic.lib.tools.mcp import mcp_message

prompt = await mcp_client.get_prompt(name="my-prompt")
response = await client.beta.messages.create(
    model="claude-opus-5-6",
    max_tokens=1024,
    messages=[mcp_message(message) for message in prompt.messages],
)
```